Once `setup init` has attached to a tunnel or created one, it continues with the rest of provisioning for MCP tunnels on Claude Platform (research preview):

1. It generates a CA and a server certificate.
2. It registers the CA.
3. It retrieves the tunnel token.
4. It writes all outputs to the destination set by `--output`.

```bash
docker compose run --rm setup init \
  --api-url <claude-api-base-url> \
  --output dir:/path
```